**New to this plugin. Say Claude for Financial Advisors is drafting a plan and the platform has flagged one of the funds. It seems like the flag would be handy in the rationale memo. Should Claude include it there?**

No, the plugin's fund-health rules tell Claude to leave it out. Fund-health content means the health flags and accompanying fund ideas that a connected platform returns about a portfolio's holdings, and the rules bar it from two kinds of places: anywhere a figure is measured against a reference, and any proposed change.

Four outputs are named explicitly: a drift table, a draft plan, a before-and-after comparison and a rationale memo. In your example, the flag stays out of both the draft plan and the memo.